**A daily GitHub Action for debugging with Claude**

A GitHub Action can serve as the home for an automated debugging workflow built on Claude. The action runs automatically every day and monitors the production environment of an application. Instead of a developer debugging manually, the workflow delegates the entire debugging process to Claude. The Claude with Amazon Bedrock course on Claude Academy presents this design for an application whose logs are in CloudWatch.